To keep stored transcripts small, a language-tutoring service runs a nightly job that tidies long-running lessons. It deletes the message that introduced an old flashcard tool and fixes a typo in another tool's description. The next morning, resumed lessons have thinking that no longer verifies.

Those messages were `role: "system"` tool definitions sent under the Claude API beta `inline-tools-2026-09-15`, which defines tools inside the conversation through `tool_addition` blocks. Preserved thinking checks that everything before a replayed `thinking` block is unchanged, and a definition message is part of that history. Rewording or deleting one is an edit like any other.

The cleanup job should leave these messages as sent. To correct the typo, append a new `tool_addition` with the same name and the fixed description, which replaces the tool from that message on. To retire the flashcard tool, append a `tool_removal` by reference.